Auto, the model router in unified Claude (beta, Enterprise plan), picks a model by having a Claude model read up to 2,000 characters of a chat's first message, plus the types of any attached files. If that message is just a greeting or plain chat, Auto does the same with the next one, up to the third message. Anthropic keeps each request, with account and tool details, and its answer for 28 days, even if the chat is deleted or the organization's retention period ends sooner. Safety flags, legal holds, or the organization's agreement can extend that period.